Hundreds of pages of safety documentation can be processed, compliance evaluated, and comprehensive audit reports generated by a set of AI agents that run on Claude through Google Cloud. Anthropic describes these three abilities in a customer case study about automating internal safety audits. The multi-agent system that has them was built by AES, a global energy company.